A document that an earlier Claude model encodes as 1,000 tokens (the smallest units a language model works with) would come to roughly 1,300 tokens on Claude 4.7, on later models, and on Claude Mythos Preview. Nothing in the document has changed. The rise of approximately 30 percent comes from the newer tokenizer that those models use to split text into tokens. Because 30 percent is approximate, token counting with the intended model supplies the real number.